**Q: I'm just starting with the Zoom Video SDK on Windows and it looks like a huge API. Is there one idea I should learn before anything else?**

Learn the 3-step pattern first. The video-sdk/windows skill, part of the partner-built Zoom plugin in the anthropics/knowledge-work-plugins repository, treats its SDK Architecture Pattern (`concepts/sdk-architecture-pattern.md`) as the master document, and it presents the pattern as universal:

1. Get a singleton, such as the SDK itself, a helper, the session or the users.
2. Implement a delegate, which holds your event callbacks.
3. Subscribe and use the feature.

The skill tells anyone implementing a specific feature to begin with that document, then use the Singleton Hierarchy to navigate to the feature and the API Reference for method signatures.